**Q: Estate and tax are a single combined brief in Claude's Financial Advisors plugin, correct?**

Not quite. The Financial Advisors listing on the Claude marketplace names them as two separate uses, Estate Brief and Tax Brief, and gives each its own example prompt with a sample client name. For Estate Brief, the request is to summarize a family's estate documents ahead of a yearly meeting: "Summarize the Johnson family's estate documents before their annual review". For Tax Brief, the request is a year-end brief for one household: "Put together a year-end tax brief for the Martin household".